**A design check that keeps subagent web calls from all failing**

One comparison prevents a subagent from ending up with a web tool that errors on every use. For each tool, take the hosts that the listed agent allows and confirm that the session's agent covers each of them. Lists with nothing in common leave the tool available in a Claude Managed Agents (beta) multiagent session, but each call comes back as `url_not_allowed`. Since `web_search` and `web_fetch` carry separate lists, check both. The rule is to keep the listed agent's `allowed_domains` inside the session agent's `allowed_domains`.